**Q: As I understand it, the integration-management skill escapes text taken from documents but doesn't need to escape its own column headers. Is that accurate, and what does the escaping involve?**

That's accurate. In Anthropic's corporate-legal plugin, the integration-management skill applies its formula injection defense to every cell containing text from a document, a tool result or a user paste. Column headers the writer controls and values it computes are considered safe. The method is to prefix the cell with a single quote:

```
'=SUM(A1:A10)
```

With the prefix, `=SUM(A1:A10)` is displayed as text and is not executed. CSV output needs one more step: embedded commas, double quotes and newlines must also be escaped with RFC 4180 quoting.